**Q: If my OpenShell ceiling only grants `access: read-only`, the agent can't send data out. True?**

No. The `openshell-policy` quickstart in anthropics/claude-quickstarts warns that every host allowed by a ceiling, the signed limit on an agent's network access, is a way out. In NVIDIA OpenShell, `access: read-only` means the methods GET, HEAD and OPTIONS on every path. A query string, a header or a GET body still carries data to whoever runs the host.

WebSockets are a second gap, because an upgrade ends inspection. Once a server answers 101, OpenShell relays bytes both ways with no further checks. Do not allow a host that offers a WebSocket upgrade unless you accept that.